The file `small-business/shared/personal-data.md` belongs to Anthropic's small-business plugin in the GitHub repository anthropics/knowledge-work-plugins. It is shared across the whole plugin and sets one rule for personal fields that reads the same in every skill: "use a field to do the work, never reproduce it." The file gives its reason directly. Payroll, HR, tax, ledger, payments and support systems connected to the plugin return more about a person than any deliverable needs.